Reading a Claude Messages API request, you can tell the origin of a pinned Agent Skill from the shape of its `version` string. Eight digits forming a date, as in `20251013`, point to a pre-built Skill managed by Anthropic. A generated string like `skver_01AbCdEfGhIjKlMnOpQrStUv` points to a Skill that someone in the workspace uploaded. The first kind is an Anthropic Skill with date-format versions, and the second is a custom Skill with auto-generated version IDs.